During a cleanup of his team's Claude Code marketplace, Nikolai has to change `formatter` to `code-formatter` and retire `legacy-linter`. A trial run left one tester with `Plugin "<name>" not found in marketplace`, and he doesn't want to walk everyone through editing their settings.

A top-level `renames` map in `marketplace.json` handles both cases. With it, Claude Code migrates existing users instead of reporting that error. A maintainer adds the map when a plugin's `name` must change and also when an entry is removed from `plugins`. Each former name maps to its current name, or to `null` when the plugin is gone:

```json
{
  "name": "your-marketplace",
  "owner": { "name": "Your Org" },
  "plugins": [
    { "name": "code-formatter", "source": "./plugins/code-formatter" }
  ],
  "renames": {
    "formatter": "code-formatter",
    "legacy-linter": null
  }
}
```

After editing the map, Nikolai runs `claude plugin validate .` in his shell to check it.